An `org:admin` OAuth token and an Admin API key (`sk-ant-admin...`) are the two credentials that a Claude Console organization can use with Claude Platform's Usage and Cost Analytics API (beta), the endpoints that report token counts, request counts and USD cost. Either one works for `/v1/organizations/analytics/usage` and `/v1/organizations/analytics/cost`. A Claude Enterprise organization authenticates differently and calls these same endpoints with a `read:analytics` key.